A response that limits a Claude Code request but lacks the unified quota headers is not a plan limit, because a real limit response includes those headers. Claude Code treats it as a brief throttle on the API side, unrelated to your plan quota. A short wait followed by another attempt is the fix, and status.claude.com is the place to look if it continues. The error reads:

```text
API Error: Server is temporarily limiting requests (not your usage limit)
```